Claude Sonnet 5.6 pricing is quoted per million tokens (MTok): input is $2 / MTok and output is $10 / MTok. These are base prices. Sending requests to Claude Sonnet 5.6 through the Batch API takes 50% off, and the discount covers input tokens and output tokens alike. At base rates, an output token costs five times as much as an input token.